**Q: Same channel, two Claude Tag API reads, and the source for `model` was `null` once and `{"type": "default"}` once. Which is right?**

Both are. Every channel or workspace object includes `sources` (`Sources` in C# and Go), which names the level behind each setting's value, and the answer depends on the kind of read.

Reading stored values, a set setting points to the channel or workspace itself, and an unset one has `null`. Reading what applies (`include_inherited` set to `true`), a setting points to whichever level sets it, or to `{"type": "default"}` when no level does. Your two results together mean that no level sets a model. Instructions are the exception, since their source is a list. The Claude Tag API is in beta and restricted to Claude Enterprise organizations.